An agent that was pinned to `"us"` now follows the workspace's default inference geography, though nobody asked to unpin it. In Claude Managed Agents, an update like this to `POST /v1/agents/{id}` explains it:

```json
{"model": {"id": "claude-opus-5-6"}}
```

A supplied `model` object replaces the stored one, and `effort` is the sole field that can survive being omitted. The missing piece here is `inference_geo`, the setting that pins which geography serves the agent's model requests. Leaving it out of a supplied `model` object removes the pin.